# Troubleshooting: Claude Code won't authenticate or route to Claude Platform on AWS

Claude Platform on AWS is the Claude API run by Anthropic with AWS authentication and AWS Marketplace billing. These entries cover credential and routing mix-ups in Claude Code.

**My existing Claude Console API key doesn't work.**
An AWS Marketplace subscription creates a new Anthropic organization tied to your AWS account, apart from any organization you had before. Credentials don't carry over between them. Take both the workspace ID and the API key from the AWS-linked organization. To create a key, open **Claude Platform on AWS → API keys** in the AWS Console and set the result as `ANTHROPIC_AWS_API_KEY`.

**My AWS credentials seem to be ignored.**
Check whether `ANTHROPIC_AWS_API_KEY` is set. The workspace API key, sent as `x-api-key`, takes precedence over SigV4 signing with AWS credentials, and any AWS credentials in the environment are then ignored.

**I have AWS credentials, but Claude Code isn't using the platform.**
Credentials alone never switch it on, because Claude Platform on AWS is opt-in through `CLAUDE_CODE_USE_ANTHROPIC_AWS=1`.

**Traffic goes to Amazon Bedrock or Microsoft Foundry instead.**
Both providers outrank Claude Platform on AWS in provider routing. Remove their variables if they are set:

```bash
unset CLAUDE_CODE_USE_BEDROCK
unset CLAUDE_CODE_USE_FOUNDRY
```

**I expected `/login` to sign me in with my claude.ai subscription.**
For Claude Platform on AWS, `/login` and `/logout` don't sign you into a claude.ai subscription. Authentication runs through your AWS credentials or your workspace API key.